**Granting access on Azure, where a prefix doesn't limit a role**

A self-hosted Claude Managed Agents server is meant to have one identity confined to its secret prefix, but Azure roles are scoped to a whole key vault. The fix is a dedicated key vault for the deployment, one that uses Azure role-based access control. The server's identity then gets a custom role assigned on that vault. The role is created from `azure-key-vault-role.json` in the archive's `iam/` directory, once its `SUBSCRIPTION_ID` placeholder has been replaced.